Archive files, for example `.zip` and `.tar.gz`, can be mounted as they are in a Claude Managed Agents (beta) session, because the agent can extract them using bash. An archive takes an ordinary file entry in the `resources` array, shown here in Python:

```python
resources = [
    {"type": "file", "file_id": "file_abc123", "mount_path": "/project.tar.gz"},
]
```

The agent finds it at `/mnt/session/uploads/project.tar.gz`. Like every mounted file, it is a read-only copy, and the originally uploaded archive is not modified.